**Q: Mostly I want to know how much money I've got and who's late paying me. Where does the Business Pulse report cover that, and what will I see?**

Look under Cash & Finance. In the business-pulse output template of Anthropic's Small Business plugin, that part reports three headline figures: the cash balance with its week-over-week change, month-to-date revenue compared with last month, and outstanding accounts receivable (money customers owe you) across the number of open invoices. Late payers appear in a list headed "Overdue > 30 days," where each line gives the customer, the amount and the number of days overdue. The Cash & Finance heading also shows a green, yellow or red status.